Hubstaff has a listing in the Claude marketplace at claude.com/marketplace/plugins/hubstaff. The listing carries the tagline "AI-ready workforce insights" and includes an "Add to Claude" link, through which Hubstaff can be added to Claude. What the listing describes is the Hubstaff MCP server, which it presents as a way for AI tools to work with workforce data.